Builder obligations and deployer obligations are nearly opposite exercises, according to a setup skill in Anthropic's `claude-for-legal` repository. A builder here is a company that makes AI products, while a deployer puts off-the-shelf AI tools to use. Because governance postures differ so widely between companies, the skill is written to find out first which of the two it is dealing with. The skill taking this position is `cold-start-interview` in the `ai-governance-legal` plugin.